**What the user is told after a call is logged**

Once a call has been written to HubSpot, the user receives a summary with five parts. It opens with the deal the call was logged to, then gives the call's title, duration and time. Any newly created contact is listed with its association to the deal. A notice follows that the call body is a placeholder, since the calendar event in the scenario had no description. A reference to the deal in HubSpot closes it. This is the report step, the sixth and last, in the log-call example for crm-autopilot, a skill in Anthropic's small-business plugin.